Whether a developer wants consumption or spend broken down by project or project tag, the same group and filter parameters apply, because the Usage and Cost Analytics API's cost endpoint and usage endpoint both take them. Project and project tag reporting on Claude Platform is a beta feature, and the header that identifies the beta is `analytics-usage-cost-2026-08-24`.